**Q: A colleague told me Anthropic says it tests Claude on citation accuracy, which matters a lot to us as lawyers. Is that right?**

Your colleague is right about the claim. On its Claude for legal teams page, under the heading "Models built for legal reasoning," Anthropic states that Claude is tested on three things: contract review, citation accuracy, and long-document comprehension. In the same sentence it says that its models "meet high legal benchmarks." This is Anthropic's own statement about its models, made in general terms, and that sentence doesn't name a particular Claude model version, benchmark, or score.